**Keep-alive versus the 1-hour cache on Claude Sonnet 5.5**

The keep-alive strategy sends small extra Claude API requests, with `max_tokens` at 1 in Anthropic's runs, to refresh the 5-minute prompt cache during idle time. On Claude Sonnet 5.5's triage job it undercut the 1-hour setting when pauses were occasional and lasted 6 to 32 minutes: 13% to 20% cheaper across runs at 5% of turns paused, and 3% to 10% cheaper at 10%. Once a pause of 6 minutes or more preceded every turn, the 1-hour setting cost less.